A coding tool that acts as an agent and lives in the developer's terminal and repo: that is how Anthropic characterizes Claude Code when introducing it to newcomers. The wording comes from the description of a one-hour introductory webinar led by Anthropic's Claude Code specialist team, titled "Claude Code: Foundations".